A platform lead at a logistics company notices that some of the tool servers her engineers hook up to Claude Code bring their own packaged skills along. She wants one company-wide decision on whether those are available, not a patchwork of team conventions. The Claude Code setting for this is `disableDirectMcpSkills`. It turns skills from MCP servers other than connectors on or off for an organization. Connectors are the exception: the key concerns only the other MCP servers.

Its scope is `Managed`, which means it can go only in the settings the organization deploys. It has no place in an engineer's `~/.claude/settings.json`, nor in a repository's `.claude/settings.json` or `.claude/settings.local.json`. She therefore adds `disableDirectMcpSkills` to the company's managed settings.